Getting a new AWS KMS key listed and tested on Claude Platform takes a short run of clicks in the Claude Console. The registration part for a customer-managed encryption key (CMEK) begins with **Add key**, asks for a **Display name** and the **AWS KMS** selection, moves on with **Continue**, and ends when you paste the ARN and click **Add**. Testing follows from the **Encryption keys** list, where the control beside the key is **Verify**.